**The `file` source type for PDFs (Python SDK)**

`{"type": "file", "file_id": ...}` is the source that makes a `document` content block point to a PDF uploaded through the Files API. The ID is the `id` attribute of the object that `client.files.upload` returns. That method takes a tuple of filename, a file object opened in `"rb"` mode, and the MIME type `"application/pdf"`.

```python
import anthropic

client = anthropic.Anthropic()

with open("/path/to/document.pdf", "rb") as f:
    file_upload = client.files.upload(file=("document.pdf", f, "application/pdf"))

document_block = {
    "type": "document",
    "source": {"type": "file", "file_id": file_upload.id},
}
```

The block goes into a user message for `client.messages.create`. Amazon Bedrock and Google-managed Google Cloud accept base64 only; Microsoft Foundry needs a Hosted on Anthropic deployment.